Concurrency in a prompt evaluator is the number of API requests it has running at the same time while it tests a prompt automatically. Claude Academy's course Claude with Google Cloud's Vertex AI advises being mindful of API rate limits when setting up the evaluator. Start with low concurrency, meaning 1 to 3 concurrent requests, and increase the number only if you do not encounter rate limiting errors.